A writing-focused lesson points to likely gaps in organizational and sentence-level structure, while a comprehension-focused lesson points to likely gaps in vocabulary and fluency. Those are the assumptions to make about a below-level student when the teacher has supplied no formative data, and each one is the nearest prerequisite for the lesson's primary literacy skill. Claude is given this "most proximal prerequisite" rule in the ELA reference of the `k12-lesson-differentiation` skill, found in Anthropic's anthropics/k12-teacher-skills repository.